Tomasz maintains a Model Context Protocol (MCP) server for a warehouse inventory system. His code switches on an optional add-on only when the client announces it. The add-on has since been adopted into the main protocol, and he wonders whether newer clients that never mention it should still get the feature.

They should. In MCP such add-ons are called extensions: optional additions to the specification that define capabilities beyond the core protocol. A Standards Track SEP (a formal proposal to change the specification) can promote an extension into the core specification in a particular protocol revision, called R here. For any request that declares R or a later revision, the feature is core behavior, whether or not the extension is advertised. Tomasz should therefore decide by the revision that the request declares: at R or later, the feature applies without any announcement. Requests on earlier revisions remain governed by the extension's final revision.